**The prove lever: three dimensions of measurement for Claude Code**

Anthropic organizes cost management for Claude Code on Google Cloud into a framework of three levers named control, track and prove. Control governs and apportions usage and costs. Track makes the spend visible. Prove maps usage to return on investment (ROI). According to Anthropic, the metrics that platform engineers most want from Claude Code fall within three dimensions: usage, developer satisfaction and impact. Each draws on different evidence.

*Adoption and usage* metrics count activated users and their weekly and daily usage. From them an organization learns how deeply the tool is used, how well users are retained over time, and who the power users are. All of these metrics derive from the OpenTelemetry data that Claude Code exports.

*Satisfaction* metrics describe the engineers' experience: happiness with Claude Code, perceived time savings, confidence in output, and friction. They come from a short survey given before and after rollout and from ongoing user check-ins afterward.

*Impact* metrics assess engineering outcomes. Throughput, cycle time and review speed are compared against a baseline, and qualitative measurements are added for specific bodies of work. Anthropic notes that the baseline already exists in the organization's delivery history in source control and tickets.

For impact, Anthropic offers a starting set in three groups, most of it built around the pull request (PR):

- **Time**, or how quickly work ships: PR cycle time from open to merge, and code review turnaround.
- **Effort**, or how much work each change takes: review iterations per PR, and review comments and rework per PR.
- **Volume**, or what freed capacity delivers: PRs per engineer, deployment frequency, and named bodies of work, meaning the specific backlog items that teams shipped with that capacity.

Anthropic presents these as directional reference points, not rules.